**Granting a new service access to the warehouse**

A cloud administrator is writing an IAM policy so that a reporting service can query Amazon Redshift, and she wants to grant what is needed for each setup.

The redshift-api skill reference in Anthropic's claude-tag-plugins repository splits the Amazon Redshift Data API permissions into two layers. The first is the `redshift-data:` actions, such as `redshift-data:ExecuteStatement`, `:DescribeStatement` and `:GetStatementResult`, granted on the cluster or workgroup ARN.

The second layer retrieves credentials and depends on how the service connects:

- A provisioned cluster with `DbUser` needs `redshift:GetClusterCredentials` (or `GetClusterCredentialsWithIAM`) on `dbuser:<region>:<account>:<cluster>/<dbuser>` and `dbname:.../<database>`.
- Serverless needs `redshift-serverless:GetCredentials` on the workgroup ARN.
- Secrets Manager needs `secretsmanager:GetSecretValue` on the secret ARN.

If the reporting service targets a Serverless workgroup, for example, her policy combines the `redshift-data:` actions it uses with `redshift-serverless:GetCredentials`.